# Pairing session: first-time setup of a plugin release pipeline

Two engineers are setting up a release pipeline on the Claude Platform Plugins API. They have reached the step **Check the scan of the version you want served**, and the content scan still says `processing`.

**Noor:** It has been sitting there for ten minutes. Shall I send the same files again?

**Emil:** No. While a scan is `processing`, the same files must not be uploaded again. We repeat this step later, against a time limit we pick ourselves. Ours is 15 minutes. If we reach it several times and the scan is still `processing`, we contact support.

**Noor:** Are we stuck with this version until then?

**Emil:** We may move to a different one, just not by re-sending identical files. The plugin isn't pinned yet, meaning its served version isn't fixed, so members can lose it after an upload.

**Noor:** How do we choose where to move?

**Emil:** There are three cases, and we take the first that fits. If another stored version already has the content we want served, we repeat the check for that version. Failing that, if the plugin is unpinned and the scan doesn't withhold its served version, we finish the setup with that version and send the new one through the steps for each new build. In any other case we upload a new version and check its scan.

**Noor:** And if that upload gets the same result?

**Emil:** With nothing more to change in the files, we stop uploading and contact support.

**Noor:** Suppose it finishes as `completed` with `unknown`.

**Emil:** The remedy for `unknown` is to store a new version. A second `unknown`, with nothing left to change in the files, also goes to support. Whichever version we move to becomes the one we want served.